**We've run on `mcp-client-2025-11-20` for months and it works fine. Are we actually missing anything?**

Two capabilities. Under that header, the MCP connector (beta) in the Claude Messages API offers neither pinned tool lists nor images from MCP tools. Pinning fixes a server's tool list so that server-side changes don't alter what Claude receives mid-conversation. Image support brings back things like charts and screenshots.

| Beta header | Pinned tool lists | Images from tools |
| --- | --- | --- |
| `mcp-client-2026-11-21` | Yes | Yes, except images the API leaves out |
| `mcp-client-2026-09-15` | Yes | No |
| `mcp-client-2025-11-20` | No | No |

Moving to `mcp-client-2026-09-15` gains pinning only, while `mcp-client-2026-11-21` gains both. Send one MCP beta header, and choose one that your platform accepts.